From a cloud session or the desktop app, Claude Code can look up which plugins and which skills your claude.ai account has enabled. Plugins come from the `ListPlugins` tool, and skills come from the `ListSkills` tool. Outside those two environments the tools aren't offered, and using Claude Code on a third-party provider rules out both of them.